Nadia's climbing gym takes bookings through software that isn't among the tools named for her weekly growth brief, and she wants those numbers included. The marketing-monday skill in Anthropic's Small Business plugin describes its named connectors as "the tested paths, not a wall." When an owner wants a tool that isn't connected or listed, the skill tells Claude to offer `build-connector`. That skill checks the connector directory first and otherwise connects through Zapier, and it never hand-builds against a raw API. Once the connection exists, Nadia's booking tool joins marketing-monday like any other optional connector. It also falls under the same approval gates, so rules such as per-review approval for public replies and no win-back messages from this command still apply.